A developer who wants a PHP application to call the Claude API, for example to send a prompt and print Claude's reply, can use a library built for that language. That library is the Anthropic SDK for PHP. Its job is to connect PHP code to the Claude API, and it does so through a client class and methods such as `$client->messages->create()`. PHP 8.1.0 is the minimum version, and a PSR-18 HTTP client must also be installed.